"PulseAudio not starting" is one of the common issues covered in the Zoom plugin's Linux guide for the Zoom Video SDK (anthropics/knowledge-work-plugins repository). The fix has three commands, run in order: `pulseaudio --kill` kills the existing instance, `pulseaudio --start` starts fresh, and `pulseaudio --check` checks the status.

```bash
pulseaudio --kill
pulseaudio --start
pulseaudio --check
```